# How to Check Headless Jobs Against Claude Code 2.1.277

Headless use means running Claude Code non-interactively with `claude -p`. Anyone moving such jobs, or SDK integrations, to version 2.1.277 can work through these steps.

1. **Look for the TaskOutput tool in your setup.** This deprecated tool was removed in 2.1.277. Claude now uses Read to open a background task's output file.

2. **Find the two controls that stopped working.** The `taskOutputMaxChars` setting and `TASK_MAX_OUTPUT_LENGTH` no longer have any effect, so a job should not depend on either one.

3. **Check the repository before calling `/ultrareview`.** In a non-interactive session, the command refuses when the repository has no base branch or shared history. If there is nothing to review, its message says which case you are in and offers a command that reviews your latest commit. The first commit of a new repository is reviewed in full.

4. **Read the dangerous-rm prompt when it appears.** The permission prompt names the flagged `rm` command and suggests a `${VAR:?}` guard, a change made so that headless runs can recover.

5. **Expect a different start-up.** For SDK and `-p` use, the first turn no longer waits on the per-directory CLAUDE.md lookup.

6. **Account for one less background request.** The background Haiku auto-title request was removed from `claude -p` runs. The removal covers runs launched outside an SDK or IDE.